**Is there a way to run my Reddit ad account from inside Claude? I'm nervous about it changing things without asking me first.**

Yes. Reddit Ads by Markifact is a plugin listed in the Claude marketplace, and its purpose is to let you create Reddit Ads, manage them and report on them while working in Claude. On your worry about unapproved edits, Markifact's listing is direct: "Every change waits for your approval." A change that the plugin prepares for your advertising is held until you agree to it, so you are the one who decides whether it goes ahead.